Henrike swapped two steps in a script that coordinates her documentation reviewers and relaunched it. Every reviewer had finished earlier, so she expected instant results, yet three of the four went back to work.

Her script is a Claude Code dynamic workflow, which orchestrates subagents. On a resume or relaunch, Claude Code replays the run in the order agents start, and a completed agent normally returns its saved result. That holds until the first agent whose prompt differs from the previous run, either because the script was edited or because an earlier agent returned something different. That agent runs again, and every agent after it does too, completed or not.

Her original script started A, B, C, and D, and the edit made it A, C, B, and D. The second agent to start became C where B had been, so A came from cache while C, B, and D reran.